A reporter who needs to look back at an AI model's output in order to say what goes wrong does not yet understand the bug well enough to report it, in Anthropic's judgment. A simple way to test for this before submitting is to shut the editor and describe the flaw from memory. Anthropic suggests this self-check in its article "Preparing your security program for AI-accelerated offense," alongside its rules for reporting vulnerabilities upstream.